Queue age keeps rising, yet the number of available CI runners looks normal, and the scheduler was deployed during the same window. Anthropic's anthropics/oncall-kit reads that combination as machines being present but jobs not getting assigned to them, and its recommended move is proposing a rollback of the deploy. In the fictional runner-infra triage reference that ships with the kit, this pattern usually means a scheduler regression.